A contractor joins a team whose interior-design agent drafts furniture lists for studios, each paying for its own Claude usage. Her ticket says only "make the container use the studio's credential", and she wants the order of operations.

Linked billing (Claude Platform OAuth, a Beta Service) gives each studio an OAuth access token. The Anthropic SDK, Claude Code, and the Claude Agent SDK can all read it from a credentials file in a configuration profile. The setup has four steps:

1. Add a profile at `configs/customer.json` with authentication type `user_oauth` and no `client_id`.
2. Write the access token to `credentials/customer.json` before the agent starts, and again after each refresh.
3. Set `ANTHROPIC_CONFIG_DIR` to the configuration directory and `ANTHROPIC_PROFILE` to `customer`.
4. Unset every other credential, because each can take precedence over the profile.